Prompt suggestions in Claude Code became less frequent in one situation with version 2.1.349, released December 16, 2026. After 8 turns in a row started by background tasks, they appeared less often in cloud sessions, the desktop app and VS Code. The purpose was to save usage until you were back.